**Validate Plugin Marketplace Repository**

Validate Plugin Marketplace Repository is an endpoint of Anthropic's Plugins API, called as `POST /v1/organizations/plugin_marketplaces/validate_repository`. It takes a plugin marketplace held in a public GitHub repository and checks whether it would synchronize into claude.ai. The call neither connects the marketplace nor stores it. When the marketplace directory is packaged as a `.zip` instead, the endpoint to use is Validate Plugin Marketplace Archive. The Plugins API is limited to Claude Enterprise organizations that do not have HIPAA readiness enabled.